Kenji's client library throws an error on replies from an older partner server, because a field that says what kind of result arrived is missing. He considers dropping support for that partner.

The field is `resultType`, which appears in the `DiscoverResult` returned by `server/discover` in Model Context Protocol (MCP) version 2026-07-28. It is a string indicating the type of the result, so the client can determine how to parse the object. Servers implementing 2026-07-28 MUST include it. Servers on earlier protocol versions do not send it, and for backward compatibility the client MUST treat the absent field as `"complete"`. Kenji's parser should fall back instead of failing, as in this TypeScript line:

```ts
const resultType = result.resultType ?? "complete";
```

His own 2026-07-28 server must still send the field explicitly.